A missing `accountId`, stale server-to-server (S2S) credentials, and event and API schemas that mismatch across versions are the hazards for a backend that automates Zoom administration through Rivet. Such a backend takes an internal request to create or update Zoom resources, makes its REST calls through the Rivet endpoints that wrap them, and relies on webhooks for confirmation of the completion state. The partner-built Zoom plugin in anthropics/knowledge-work-plugins describes this design in its rivet-sdk skill as the ISV admin automation service.